Attaching your own skill to an agent in the Claude Managed Agents beta takes an entry of type `custom`, while attaching one of Anthropic's takes type `anthropic`. Version 1 of a custom skill is referenced like this:

```json
{ "type": "custom", "skill_id": "skill_abc123", "version": "1" }
```

Anthropic's `xlsx` skill is referenced like this:

```json
{ "type": "anthropic", "skill_id": "xlsx" }
```

The two kinds can appear side by side in the same list, which is the `skills` field of the CreateAgent request body.